# Design note: an "open threads" gauge for multiagent sessions

**Goal.** Our dashboard should show how many child threads each Claude Managed Agents session has open, using webhooks (beta). A thread is the line of work that belongs to one agent in a multiagent session. The agent that the session runs occupies the primary thread, and the others are child threads.

**Increment.** `session.thread_created` fires when an additional agent called by the session's agent starts work, when the session's advisor is consulted, and for each thread of a workflow run. All three raise the gauge.

**Decrement.** `session.thread_terminated` fires when a child thread is archived or exhausts its retries. How reliably it balances the increment depends on the kind of thread:

| Thread | What happens when its work ends |
| --- | --- |
| Subagent | Goes `idle`; finishing does not terminate it |
| Advisor | Terminates once the consultation completes |
| Workflow run thread | Terminates when the server archives it, by the end of the run |

Because finished subagents stay in the count, the gauge measures open threads and not busy ones. We label it accordingly and record `session.thread_idled`, the webhook for an agent waiting for input, as a separate series. Workflow run threads emit that event too, along with the created and terminated events.

**Primary thread.** The gauge excludes it. Its end never appears as `session.thread_terminated`, even when the whole session is archived. The only signal is `session.status_terminated`, sent on archival or after an unrecoverable error, and we use it to close the session's row on the dashboard.

**Rejected alternative.** Alerting on every `session.thread_terminated` would page us for advisor consultations and workflow runs that ended normally.